**Letting a lead agent build its own team at run time**

A developer who wants the lead agent to create helpers during the run, rather than starting a fixed team, gives it tools for managing them. The Claude Cookbook shows this with the Anthropic Python SDK and `asyncio`, defining three custom tools: `create_subagents` spawns helpers, `get_status` reports on them, and `kill_subagents` cancels them. Between the status check and the kill, the lead gathers the helpers' reports with `wait_for_message`, a messaging tool that blocks until another agent writes. This spawn, status, collect, kill path is the recipe's async subagents pattern.